After years of piecemeal updates, a dental supply distributor's website disagrees with itself. The about page, the returns page and several product pages give different details. Operations manager Farid wants the company's own pages to be consistent, since AI systems use them.

The skill for this is `ai-entity-fact-reconciliation`, included in SEO Toolkit & AI Visibility - Automations.app, a plugin listed in the Claude marketplace on claude.com. The listing states that it reconciles verified business facts across owned pages used by AI systems. Its scope is therefore pages the business owns and facts that have been verified, which matches Farid's problem.

Five inputs are listed: approved business identity, URLs, policies, product facts and page snapshots. Farid would assemble the company's approved identity details, the addresses of the pages involved, its policies, the correct product facts and snapshots of the pages.